**Q: I'm new to the Claude Agent SDK and working in Python. Where do I tell it about my plugin folders?**

They go in the `plugins` argument of `ClaudeAgentOptions`, as a list of dictionaries. Import `query` and `ClaudeAgentOptions` from `claude_agent_sdk`, pass the options to `query()`, and loop over the results with `async for`:

```python
import asyncio
from claude_agent_sdk import query, ClaudeAgentOptions


async def main():
    async for message in query(
        prompt="Hello",
        options=ClaudeAgentOptions(
            plugins=[
                {"type": "local", "path": "./my-plugin"},
                {"type": "local", "path": "/absolute/path/to/another-plugin"},
            ]
        ),
    ):
        pass


asyncio.run(main())
```

Every dictionary has two keys: `"type"`, which the Python Agent SDK requires to be `"local"`, and `"path"`, the plugin's directory on your file system. Inside the loop, the plugins' commands, agents and other features are available to the session.